Price, default effort and knowledge cutoff are the compared specs that tell apart three current Claude models that each offer a 1M-token context window, 128K max output and always-on adaptive thinking. A `high` default effort with a Jun 2026 cutoff, at $8 / $40 per million input / output tokens, describes Claude Fable 5.2. A `medium` default with an Oct 2026 cutoff describes two models: the one at $4 / $20 is Claude Opus 5.6, and the one at $2 / $10 is Claude Sonnet 5.6.